**Q: So with Claude Code on Google Cloud we pay for what our developers actually use, and the model they pick affects the bill. Is that right?**

Yes. Claude on Google Cloud has consumption-based pricing, so the bill reflects how much developers use Claude in your Google Cloud environment. A Claude Code bill is a product of two things: how many tokens the tasks consume, and which models handle those tasks. Token consumption grows with task complexity and conversation length. Each model also has its own price per token, which is why Anthropic's October 27, 2026 article on Claude Code costs on Google Cloud names matching the model to the task as a major cost control.